**Able to look, unable to act on findings**

On-call engineer Rafael can open a teammate's Claude Security project, but when he tries to work through its findings he gets nowhere. Opening and triaging are governed by different settings. "View all projects" decides whether members may open every project in their workspace. "Triage all projects" decides whether members who already have "View all projects" may also triage findings in every project in their workspace. Archived projects are the exception: "Triage all projects" does not cover them.

Rafael's administrator can check whether the triage setting changed by calling the Claude Compliance API endpoint `GET /v1/compliance/activities`. In `ClaudeOrganizationSettingsUpdated` activities, the `updates` array records it as type `claude_security_triage_all_projects_enabled`, with `previous_value` and `current_value` as optional booleans or null. If the teammate's project is archived, turning the setting on would not help Rafael.